Dmitri joined a game studio on Monday. On his first pull request, one check finished as neither a success nor a failure, and he wonders whether he has to fix something before merging.

That check is **Claude Approvals**, which reports who still has to approve a GitHub pull request according to the repository's policy file. The start of its title explains the result: **(observe mode)**. In observe mode the check ends neutral, and GitHub counts a neutral check as passing, so this result doesn't hold up his merge.

Observe mode has exceptions, and the check can still wait, fail, be withheld, or be missing. It can wait or fail when a pull request changes a policy or classifier file, and it fails when the default branch's policy file can't be used. Dmitri's change touches only gameplay code, and his check simply ended neutral.